**Porting checklist: from `claude_project` to `claude_apps`**

You have a working report on project tags in Claude's usage and cost analytics API (beta header `analytics-usage-cost-2026-08-24`) and want it to include the tags that members add to chats and sessions. The edit is one word, followed by a few checks.

**1. Swap the name in the URL.**

| | Project tags | With chat and session tags |
| --- | --- | --- |
| Group | `group_by[]=tags.claude_project[cost_code]` | `group_by[]=tags.claude_apps[cost_code]` |
| Filter | `tags[claude_project][cost_code][]=CC-4410` | `tags[claude_apps][cost_code][]=CC-4410` |

**2. Swap the nesting in an SDK or the `ant` CLI.** The filter parameter is still `tags` (`--tags` in the CLI, `Tags` in C# and Go). Each key and its values now go under `claude_apps`, spelled `claudeApps` in Java and PHP and `ClaudeApps` in C# and Go.

**3. Expect the same URL behavior.** A filter's key and value are part of the URL and can appear in request logs. The rules for keys and values carry over: values are case-sensitive, keys aren't, and a request can filter by up to 20 tag values.

**4. Check the key.** A parent organization's key, which reports across child organizations, gets a `400` for any tag grouping or tag filter, since every organization has its own tags. Run the report with each child's Analytics API key.

**5. Recheck the grouping limits.** They match those for project tags except in two combinations. Alongside `claude_project_id`, `time_bucket_width` has to be `1d` or left unset, so an hourly project-and-tag report won't port. Alongside any other tag, including a project tag, the limits for grouping with another dimension apply and the range tops out at 3 days. Both kinds of tag share the limit of five tags, and neither uses any of the five dimensions allowed in `group_by`.